**An error in the first moment after launch**

Right after Claude Code starts, Sven's add-on throws an error about reading a property of undefined. A moment later it draws correctly. He had been guessing at a startup delay to hide the problem.

His mod (a Claude Code plugin with hooks) reads `e.viewport` in a `ui.render` hook. That object holds `columns`, `rows`, and `isFullscreen`. In the terminal and the Desktop app, it is absent until the app has measured its window, so the hook has to check for it:

```js
if (e.viewport) {
  const { columns, rows, isFullscreen } = e.viewport
}
```

Sven should also be careful with `rows`. In those two apps it is the height of the whole window, which makes it the wrong number for sizing a pane's content. For a docked `Pane`, `e.props.scroll.bodyRows` gives the rows available to his tree.